**We run Claude Platform on AWS. What does the request to list managed agents look like with AWS credentials?**

On Claude Platform on AWS, the List Agents call of the Managed Agents beta goes to a regional AWS hostname and is signed with SigV4, the AWS request-signing scheme:

```bash
curl https://aws-external-anthropic.$AWS_REGION.api.aws/v1/agents \
    -H 'anthropic-version: 2026-10-21' \
    -H 'anthropic-beta: managed-agents-2026-04-01' \
    --aws-sigv4 "aws:amz:$AWS_REGION:aws-external-anthropic" \
    --user "$AWS_ACCESS_KEY_ID:$AWS_SECRET_ACCESS_KEY" \
    -H "x-amz-security-token: $AWS_SESSION_TOKEN" \
    -H "anthropic-workspace-id: $ANTHROPIC_AWS_WORKSPACE_ID"
```

The region appears in both the URL and the `--aws-sigv4` string. Your access key ID and secret key go in `--user`, the session token goes in the `x-amz-security-token` header, and the workspace ID travels in the `anthropic-workspace-id` header.